**Q: I already have my document as a byte array. The Files API upload in the Anthropic C# SDK wants a `BinaryContent`. Do I have to build that object by hand every time?**

Not always. `BinaryContent`, the type that carries the file's data in an upload to the Claude Files API, has implicit conversions from both `byte[]` and `Stream`, so either can stand in where a `BinaryContent` is expected. Construct one explicitly when you want to control the file name and the content type. That form sets `Stream`, `FileName` and `ContentType`:

```csharp
File = new BinaryContent
{
    Stream = File.OpenRead("doc.pdf"),
    FileName = "doc.pdf",
    ContentType = new("application/pdf"),
},
```

This goes inside the `FileUploadParams` passed to `client.Files.Upload`, which works with no beta header on SDK 12.41.0 or later.